**Check for updates** pulls the latest Claude plugins from a marketplace you added in claude.ai. A second control, **Sync automatically**, can be turned on for a marketplace that you added yourself from github.com. Two other kinds of marketplace are handled elsewhere: marketplaces your organization syncs have their own setting, and Claude Code's own marketplaces have a separate auto-update setting.